Looking up the ARN of any IAM role created for an Enterprise Frontier Safeguards (EFS) customer-held S3 bucket on Claude Platform means reading one CloudFormation stack output, since there is one per role and seven in all. The role for writing is reported as `IngestRoleArn`, the role for reading as `ReadRoleArn` and the role for maintenance as `MaintenanceRoleArn`. The role for erasing media appears as `MediaErasureRoleArn`, and the role behind "Test setup" and later checks appears as `VerifyRoleArn`. The roles for transcripts and for review are reported as `TranscriptsRoleArn` and `ReviewRoleArn`.